**Q: We're moving from Claude Opus 5.5 to Claude Fable 5.2 and never set effort. I assume we stay on `medium`?**

That assumption doesn't hold. On the Messages API, the default effort level for Claude Fable 5.2 is `high`, whereas Claude Opus 5.5 defaults to `medium`. A request that leaves effort unset therefore runs at `high` once it targets Claude Fable 5.2.

Effort is one of the Claude Platform settings that trade cost for intelligence, so account for the different default when you compare the two models, and compare them on cost per completed task. If quality on Claude Fable 5.2 is fine but costs are too high, try a lower effort level on that model.